`CopyToAsync` is the final call when a Claude Files API download is written to a local file in C#. Three declarations come before it: `using var download` holds the response from `client.Files.Download`, `body` is the stream opened with `ReadAsStream()`, and `target` is the `FileStream` made by `File.Create`. The code runs on Anthropic C# SDK 12.41.0 or later and sends no beta header.

```csharp
using var download = await client.Files.Download("file_011CNha8iCJcU1wXNR6q4V8w");
await using Stream body = await download.ReadAsStream();
await using FileStream target = File.Create("output.csv");
await body.CopyToAsync(target);
```